"Placeholder" has a narrow meaning in the Compliance API's daily Security posture check: a record you create to stand in for whatever one side of the comparison lacks. The two sides are the attestation activities that your security information and event management (SIEM) system has stored from the Activity Feed, and the current results returned by the Security posture endpoint. Hold placeholders separately from the stored activities themselves.